To try new builds of a translation agency's glossary plugin without disturbing translators, a developer keeps a second copy named "staging" and moves files across by hand once they pass his tests.

A pin in the Claude Enterprise Plugins API removes the need for the copy. An organization-owned plugin is pinned once a version is chosen for members, for example with `POST /v1/organizations/plugins/{plugin_id}`. From then on, a version uploaded through the API or stored by a Git synchronization is kept and advances `latest_version_id`, but nobody is served it until someone chooses it.

His pipeline can upload each build with `POST /v1/organizations/plugins/{plugin_id}/versions`, test it, and promote it by setting `served_version_id` to that version. Both requests take an Enterprise Admin API key and accept `write:plugins`. Pinning is permanent, and a plugin in a marketplace synchronized from Git cannot receive uploads through the API.